Before letting real cooks register through its connector in Claude, a catering-order platform wants a place to break things safely. The QA engineer asks what has to be duplicated and whether the duplicate must go public.

Sign-up from a connector, part of the signing in with Claude beta, requires a test server: a copy of both the connector and its authorization server that the connector's listing doesn't use. That server gets its own OAuth app in the Claude Console, separate from the main one. The engineer creates it with the same client type, so a confidential main app means a confidential test app, and configures it the same way. Two values differ: the test app registers the test server's redirect URI, and the test server is given the test app's client ID. Publishing the test app isn't necessary.